Before editing a plugin for an organization, Claude needs its source files and an understanding of how it is structured. The files are located by searching `mnt/.local-plugins` and `mnt/.plugins` for a matching directory, with the plugin's name substituted for `<plugin-name>`:

```
find mnt/.local-plugins mnt/.plugins -type d -name "*<plugin-name>*"
```

Reading those files comes next, and changes come only after that. This order of steps is set by cowork-plugin-customizer, a skill in Anthropic's cowork-plugin-management plugin.